**Creating a new organization in Claude for Government**

*We need a separate organization for our Research Office. Once I create it, is it ready for people, or is there more to do?*

Creating it is only the first of three jobs for a Claude for Government tenant administrator. Begin on **Organizations**: expand **Add organization**, fill in the form, choose the billing account for Research Office, and select **Add**. Next, go to **Seats**, give Research Office seats from that billing account's pool, and select **Save**. Finally, the new organization needs its own routing rule, since routing rules decide which organization people land in. You add one under **Sign-in routing** on **Identity and access**.